An unmatched `server_tool_use` block, one whose `id` has no corresponding result block in the same Claude API response, identifies a deferred server tool call in a turn where Claude also called a client tool. The API adds no other marker for this state. An `mcp_tool_use` block from the MCP connector follows the same behavior. A server call whose result block is already in the response is complete and requires nothing from the developer.